A maintenance planner at a bottling plant has a search assistant built over equipment manuals. When the developer fetches three passages per question, the right one is often missing. Fetching twenty buries the useful passage among loosely related ones.

The Claude Cookbook guide "Retrieval augmented generation" (July 2, 2024) resolves the trade-off with two stages. Vector-based retrieval, which finds passages through embedding search, goes first and deliberately returns more documents than the answer needs. LLM reranking follows: Claude looks over that wider set and narrows it to the most pertinent documents. The guide's Python example pulls 20 candidates and keeps 3 by default, with `claude-haiku-5-5` choosing. Only the chosen documents become context for the final answer. The combination aims for responses that are more accurate and better suited to the context of the question.